`claude plugin install` is the shell command that installs a Claude Code plugin without starting a session, which suits a setup script. It installs at user scope (for you, in every project on the machine) unless you pass `--scope project` or `--scope local`.

```bash
claude plugin install formatter@your-org --scope project
```

Run in a terminal, this example finishes by printing `Installed plugin: formatter@your-org (scope: project)`.